MCP skills are skills that an MCP server provides to Claude Code. Using them requires Claude Code v2.1.331 or later. Skills that come from claude.ai connectors have a higher minimum, v2.1.347 or later. When such a skill has supporting files, Claude reads them from the server as MCP resources. Because the server supplies the content, some features of local skills aren't available in an MCP skill.